Capturing what the browser viewport currently shows needs no required arguments in Anthropic's beta Messages API. The single thing that can be passed is a `tab_id`, and it may be left out or set to null, so an empty input object is valid. The browser tool that takes this capture is named `screenshot`.

```json
{"name": "screenshot", "toolset_name": "browser", "input": {"tab_id": null}}
```